Mei changed the `model` field in her Claude Code settings file, relaunched without any flags, and still got the previous model. Digging through `~/.zshrc`, the data scientist finds an `export ANTHROPIC_MODEL` line she added months ago.

Some Claude Code behaviors can be controlled both by an environment variable and by a dedicated settings key, and no single rule says which is consulted first; it depends on the key. For this pair the variable comes first. Claude Code falls back to the `model` setting only when `ANTHROPIC_MODEL` is unset. `CLAUDE_CODE_AUTO_CONNECT_IDE` and the `autoConnectIde` setting have the same relationship.

Mei deletes the line from her profile, clears the variable in the open terminal, and starts again:

```bash
unset ANTHROPIC_MODEL
claude
```

For any other pair she checks the order individually instead of assuming it matches.